**What a resumption token is worth after a refusal**

A resumption token, issued by Resumable Messages (a Claude API beta, header `resumption-2026-10-08`), can come back when Claude refuses partway through a turn. With it, a different model might be able to finish that turn. The token stands in for the fallback credit token and gives an identical credit. A handoff isn't guaranteed, since some refusals carry no token. If the application restarts the turn on another model with no token, it receives no fallback credit.